# Troubleshooting: four error messages in Claude Desktop and Cowork on managed computers

These entries apply to computers managed by a Claude Enterprise organization that runs Cowork (local mode), meaning Cowork sessions in Claude Desktop on the member's own macOS or Windows computer, under the HIPAA configuration.

**"Sandbox required but unavailable"**

On Windows, Cowork tasks fail with a message that begins with these words when Claude Code's managed settings set both `sandbox.enabled` and `sandbox.failIfUnavailable` to `true`. Remove the `sandbox` block from the Claude Code managed settings that your Windows computers use. Those settings may be a `managed-settings.json` file or a registry policy. Cowork continues to run shell commands in its own virtual machine.

**"Update required"**

The installed Claude Desktop is older than the minimum version that the HIPAA configuration requires. Update Claude Desktop on that computer.

**"This account is not approved by your enterprise admin"**

`forceLoginOrgUUID` is a key in the Claude Desktop policy that names an organization. This message appears when the account the member used to sign in doesn't belong to that organization.

**"Sign-in is blocked by this device’s configuration"**

Claude Desktop can't read the `forceLoginOrgUUID` value in the Claude Desktop policy. Correct the value, deploy the policy again, and restart Claude Desktop.

The two sign-in messages involve the same key but point to different causes. "Not approved" concerns the member's account, which is outside the named organization. "Blocked by this device’s configuration" concerns the deployed policy, whose value Claude Desktop is unable to read.